**How to re-check connectors in the `regulatory-legal` plugin**

The `regulatory-legal` plugin from anthropics/claude-for-legal keeps a table of its connectors in its configuration file. Finding out which of them are actually responding does not require repeating the whole setup interview.

**Step 1: pick the right form of the command.** The setup skill, `cold-start-interview`, is meant for three situations: a fresh install, a reconfiguration, and a connector re-check.

```
/regulatory-legal:cold-start-interview
/regulatory-legal:cold-start-interview --redo
/regulatory-legal:cold-start-interview --check-integrations
```

The third form is the one for connectors.

**Step 2: expect a short run.** Given `--check-integrations`, the skill tells Claude to skip the interview and re-run only the `What's connected?` check from Part 0, the opening part of the interview that deals with role and integrations. Claude then rewrites the `## Available integrations` table in `~/.claude/plugins/config/claude-for-legal/regulatory-legal/CLAUDE.md`.

**Step 3: read the marks.** The skill sets a strict rule for each symbol.

- ✓ may be reported only if an MCP tool call actually succeeded.
- ⚪ marks a connector that is configured but untested, and it comes with a one-line how-to for confirming it.

**Step 4: confirm anything marked ⚪.** Follow the one-line instruction beside the connector. An entry in `.mcp.json` is not enough for a ✓. The skill forbids reporting success from those declarations alone, and gives the reason that doing so "misleads users into thinking something is wired up when it isn't."